**Decision guide: where to take a question about Claude in Amazon Bedrock**

People who use Claude models in Amazon Bedrock, or who plan to, can match their question to a destination with this guide.

**You want the documentation.** Read the Claude in Amazon Bedrock user guide. The Claude Help Center names that guide as the place to go in its March 16, 2026 article "Where do I find Claude in Amazon Bedrock documentation?".

**You already use Claude in Amazon Bedrock and need customer support.** The Help Center has a separate article on whom to contact, titled "I use Claude in Amazon Bedrock. Who do I contact for customer support inquiries?".

**You need access first.** Look for the article "How do I get access to Claude in Amazon Bedrock?".

**You are weighing cloud providers against each other.** A related Help Center article is titled "Compare cloud providers".

As an example, suppose a new engineer asks a teammate, "Where are the docs for Claude on Bedrock?" The teammate's answer is the Claude in Amazon Bedrock user guide. If the engineer then asks whom to contact for support, the teammate points to the customer support article instead.